`starting_at` and `ending_at` set the date range of a token-profile read on `GET /v1/organizations/analytics/usage`, part of Claude Platform's Usage and Cost Analytics API. Both values fall on UTC midnights, and the request carries `limit=1000`.

```
GET /v1/organizations/analytics/usage?group_by[]=model&time_bucket_width=1d&starting_at=<UTC midnight>&ending_at=<UTC midnight>&limit=1000
```

The angle brackets are placeholders for the chosen boundaries. The API also has date limits, row paging and rules for empty results, and these shape every read, so they are worth learning before the first query is sent.